High background RNA in a droplet-based single-cell experiment calls for a step that clears out contamination coming from lysed cells. SoupX, CellBender and DecontX are the tools suggested for it, and the step is called ambient RNA correction. Both the condition and the tool list are given by the guidelines of the single-cell-rna-qc skill in the bio-research plugin of Anthropic's knowledge-work-plugins repository, which place the step outside the skill's quality control workflow.